A folder of customer feedback can be analyzed in several reasonable ways, and the right one depends on what the feedback contains. A user can leave that choice open by writing, "Here is last quarter's customer feedback. Find out why cancellations rose and what we should change." Anthropic says Claude Fable 5, running in Claude Cowork, handles the choice well: after reading all of it and selecting a method, the model tests its conclusion against the feedback before presenting it. Supplying only material and outcome in this way is what Anthropic calls delegating the approach.